**Do the MCP server URL on my agent and the URL on my vault credential need to be character-for-character identical? One has a trailing slash and the other doesn't.**

The slash won't matter. Claude Managed Agents (beta) normalizes both values, the vault credential's `mcp_server_url` and the `url` declared for the Model Context Protocol (MCP) server, before comparing them. Scheme and host are converted to lowercase, and default ports and trailing slashes are removed.

So `https://api.githubcopilot.com/mcp/` and `https://API.githubcopilot.com/mcp` match. Host capitalization, an explicitly written default port, and a final slash are all tolerated.

Three differences do block a match: another path, another subdomain, or a non-default port. If that leaves no matching credential, the connection attempt goes out unauthenticated.